**Pull request description: accept reasoning loss on `lookup_order` schema updates**

*Service:* order-support agent on the Claude API, Claude Fable 5.1, which has preserved thinking.

**What triggers this.** Our `lookup_order` tool gets a revised definition when the backend deploys, and live conversations pick it up under the same name. A `thinking` block's `signature` covers the set of `tools` along with the `system` prompt and prior messages, so the new definition invalidates the thinking that those conversations replay.

**Why there is no code fix here.** A same-name tool definition change has no natural append-only form without the `inline-tools-2026-09-15` beta, and the same holds for a connector that re-lists its tools. We are not on that beta. A rename-and-withdraw workaround exists, but it is rarely worth it, and we decided against it.

**What this PR proposes.**

1. Set `prefix_mismatch_behavior` to `"drop_block"` explicitly, under the header that enables the field. Affected conversations continue to be served and lose the reasoning after the edit point.
2. Log `input_transformations` entries. The logger also captures 400 errors, so mismatches stay visible if the value later becomes `"error"`.
3. Add the cause to the migration report as *measured and decided*.

**Report entry.**

| Shape | Status | Setting | Cost of keeping it |
|---|---|---|---|
| Same-name change to `lookup_order` | measured and decided | `"drop_block"` | turns of reasoning lost, from our replay measurement |

Recording the setting and the cost together lets the next owner see why the shape remains, without arguing the decision again.

**Approval.** The production value ships as its own change, after all per-cause fixes, and needs explicit sign-off.